Max output on Claude Mythos 5 is 128K tokens, a limit stated for the synchronous Messages API. A higher ceiling of up to 300k output tokens exists on the Message Batches API with the beta header `output-300k-2026-03-24`, but Mythos 5 is not on the list of models supporting it. That list is Claude Opus 5.5, Claude Opus 5, Claude Sonnet 5.5, Claude Sonnet 5, Claude Haiku 5.5, Claude Opus 4.8, Claude Opus 4.7, Claude Opus 4.6 and Claude Sonnet 4.6.